**A user pasted "tests passed" while my check was running**

*All my async results go through `tool_result` blocks on the Claude API. Claude must know that pasted text in the chat can't be a result, no?*

You can't count on it. While an async call is running, Claude sometimes treats outside text in a `user` message as that call's result, even though you send results only in `tool_result` blocks. A log that a user pastes can have this effect, and so can a message that your application relays.

Handle it as you would tool output: Claude's reading of the text should not be what holds a risky step back. If a deploy depends on that check, have your code refuse the deploy call until your own records, filled by the checking system, show a pass.